**Q: I called the join method in Zoom's React Native wrapper and got back a plain number. What am I looking at?**

That number is a status or error code from the native layer. In the `@zoom/meetingsdk-react-native` wrapper, both `joinMeeting` and `startMeeting` return numeric status/error codes, a behavior that the `zoom-meeting-sdk-react-native` skill lists among its critical notes. The skill belongs to the partner-built Zoom plugin in anthropics/knowledge-work-plugins.

The wrapper is the JS part of an architecture that also has a native bridge and the iOS/Android SDK layers, and the code you received comes from the native side. Related documents in the skill include `references/wrapper-api.md`, `references/native-bridge-notes.md` on behavior differences and gotchas, and `troubleshooting/common-issues.md`.